# Reading and writing records in Common Room account research

The account-research skill in the Common Room plugin separates looking things up from changing the user's workspace. Prospector shows the distinction. The skill describes it as holding only companies that aren't in the workspace, and reading from it adds nothing to the workspace. A company found there enters the workspace only through a deliberate write.

Two such writes appear in the skill, and both use `commonroom_create_object`. The first concerns organizations. When a researched company isn't in Common Room, Claude is to ask "Want me to save [Company] to Common Room?" and create the record if the user agrees. The call carries `prospectorCompanyId` when Prospector found the company and the domain when it did not. The second concerns people. At the end of the buying-committee workflow, which looks for contacts to fill the roles a deal is missing, Claude saves the candidates the user chose by passing `prospectorContactId`. That happens only once the user has approved the names. The contacts join a segment if the user requested it, and Claude then offers outreach through compose-outreach.

General rules cover every write. Claude asks first and displays what will be written: the records, the fields with their values, and any segment. Contacts and organizations upsert, which means that saving a record that already exists updates it. Before creating a segment, Claude checks with `commonroom_list_objects` whether one already exists. Afterward it reports what was saved and anything that was rejected, along with the reason.